**Checklist: before a Claude reply goes back into a Rust conversation**

A multi-turn program on the Claude API Rust SDK (crate `anthropic`, in beta) continues a conversation with `params.add_message(message).add_message(MessageParam::user("..."))`. Run through these checks between receiving `message` and adding it.

1. **Did the reply finish?** When `message.stop_reason` equals `Some(StopReason::MaxTokens)`, the output hit the token limit and was truncated, so raise `max_tokens`. The usual `match` deals with `Refusal` and `MaxTokens` in its first arms and leaves `message.text()` for `_`. A reply that is empty, refused or cut off in a tool call is not added.

2. **Are thinking and answer read from the right fields?** With extended thinking on, a response from `client.messages()` holds them in different entries of `message.content`. A `ContentBlock::Thinking(block)` exposes `block.thinking`, while a `ContentBlock::Text(block)` exposes `block.text`.

3. **Did a fallback happen?** This check applies to requests sent through `client.beta().messages()` with server-side refusal fallbacks, the beta feature that passes a refused request to another model. Look through the content for a block whose `kind()` is `"fallback"`.

4. **If so, is the refusing model's work gone?** Thinking and tool calls positioned earlier than the `fallback` block came from the model that refused. Take them out of `message.content`.

5. **Is the order right?** The removal has to happen before any call to `tool_uses()` or `add_message()`.

6. **Is the marker still there?** The `fallback` block remains in the content after the cleanup.